A freelance infrastructure consultant, Devraj, is setting up trace export for a client and wants to know the smallest Terraform block that will work before he adds anything else.

In the Anthropic Terraform provider, the `anthropic_telemetry_destination` resource, which defines where OpenTelemetry spans are sent, requires just two arguments: `endpoint_url` and `workspaces`. The documented example uses only those:

```terraform
resource "anthropic_telemetry_destination" "example_telemetry_destination" {
  endpoint_url = "https://gateway.example.com"
  workspaces   = { all = {} }
}
```

The URL is a placeholder, so Devraj swaps in the base URL of the client's collector. Four optional arguments can follow later. `display_name` gives the destination a human-readable name of 1 to 255 characters, `headers_wo` holds request headers sent with each delivery, `headers_wo_version` tells Terraform when those headers change, and `traces` holds settings for the traces the destination receives.